# Design note: who decides what in MCP sampling

In Model Context Protocol (MCP) sampling, the server asks for a model completion with `sampling/createMessage`, but the decisions that follow belong to the client and its user. This note covers schema version 2026-07-28.

**Model choice rests with the client.** A server states its wishes in `ModelPreferences`, and those wishes are always advisory. The client MAY disregard them, and it determines both how to read them and how to weigh them against other considerations. Even a model name offered in a `ModelHint` is flexible. The client MAY translate it to a different provider's model or a different family, provided the substitute fills a similar niche. A hint of `gemini-1.5-flash` could therefore be served by `claude-3-haiku-20240307`.

**The result reports what happened.** Since the request cannot fix the model, a server learns which one ran from the `CreateMessageResult` that the client returns. Its `model` field is a required string holding the name of the model that generated the message. `role` (a `Role`) and `content` are required as well, while `stopReason` (a string) and `_meta` (a `MetaObject`) are optional.

**Release of the output rests with the user.** The client should inform the user before it hands the sampled message back. The person can then inspect the response and decide whether to allow the server to see it, which keeps a human in the loop.

**The types are deprecated.** SEP-2577 deprecates `CreateMessageResult`, `ModelHint` and `ModelPreferences` as of protocol version 2026-07-28. They are not removed yet: each remains in the specification for a minimum of twelve months, and the deprecated features registry is the place to check on them.